Diego runs an invoice-processing job in .NET that is pinned to an early December build of its Claude client. He wants to try newer models, and his code also branches on why each response ended, so he needs to know which package version covers both.

Anthropic C# SDK 13.24.0 (2026-12-21) added the models `claude-opus-5-6` and `claude-sonnet-5-6`. It also added a stop reason, the value that says why a response ended, named `schema_enforcement_failed`, along with thinking titles (beta). A day later, version 13.25.0 (2026-12-22) added `schema_enforcement_failed` to the beta `stop_details` types.

For the two models and the new stop reason, 13.24.0 is the version Diego needs. If his job reads `stop_details` in the beta types, he needs 13.25.0, where that field also became a union whose type must be checked before a refusal's fields are read.